**Worked example: zooming in on an afternoon traffic spike**

An engineer at a Claude Console organization saw one API key surge on September 1, 2026 and wants the busiest minutes. The tool is `GET /v1/organizations/analytics/usage`, the token-count endpoint of the beta Usage and Cost Analytics API. Raw HTTP calls need an Admin API credential, an `anthropic-version` header, and `anthropic-beta: analytics-usage-cost-2026-08-24`.

First comes the key's ID, which she copies from the Claude Console. The List API Keys endpoint returns it as well, and List Workspaces does the same for workspace IDs.

Her first attempt uses `time_bucket_width=1h` from `2026-09-01T10:43:00Z` to `2026-09-01T15:43:00Z`. The rows cover 10:00 to 15:00 UTC, and the surge near 15:30 is absent. Both ends of a range are rounded down to a UTC bucket boundary, so the end became 15:00. Dropping the bucket width would not help, since unbucketed ranges round down to the hour.

Minute buckets give the needed resolution. The query parameters are:

```
starting_at=2026-09-01T14:00:00Z
ending_at=2026-09-01T16:00:00Z
time_bucket_width=1m
api_key_ids[]=apikey_01Rj2N8SVvo6BePZj99NhmiT
order_by=requests
```

Two rules shape this request. Any use of `time_bucket_width` makes `ending_at` a required parameter. The `1m` width restricts the span to 24 hours, which two hours satisfies; a three-day investigation at this resolution would take three requests.

With `order_by=requests`, the minutes with the most calls lead. Omitting `order_by` would rank by `total_tokens`. Choosing `output_tokens` or `uncached_input_tokens` would isolate one kind of token, and `time` would list the minutes in sequence, newest first unless `order=asc` is added.